The chief of staff to a general counsel notices that much of the department's time goes to work other than reading contracts: routine replies, judging how serious a problem is, and getting ready for meetings. She wonders whether Anthropic's Legal Productivity Plugin has anything for those jobs. Three of its six skills, each covering one area of legal work, match them. For routine replies, `canned-responses` covers template management, response categories and escalation triggers. For judging seriousness, `legal-risk-assessment` covers a risk severity framework, classification levels and escalation criteria. For meetings, `meeting-briefing` covers meeting prep methodology, context gathering and action item tracking. Escalation appears in the first two, so both deal with the question of when a matter should be passed upward. The plugin assists with these workflows but does not provide legal advice.